After twenty years of running a dry-cleaning shop, Helen gets an AI research summary in minutes that suggests a pickup-and-delivery service is a strong move. Her experience with her own customers tells her otherwise, and she wonders whether to defer to the summary. Claude Academy's AI Fluency for Small Businesses course is direct on this point: AI accelerates research but doesn't replace expertise. The business owner is still the decision-maker, applying their own business judgment. For Helen, the summary's value is speed, since it gathered material faster than she would have alone. She reads it, weighs its points against what she knows about her shop and her neighborhood, and makes the call on delivery herself.